**We summarize old turns on the client and keep the last few verbatim. We can't use betas. What's the append-only way to do this on Claude Fable 5.2?**

There isn't one without the `compact-2026-09-04` beta (on-demand compaction). Keep-tail compaction, like background compaction, is a tier 3 (recurring) break under the Claude API's preserved-thinking check: the `thinking` blocks in kept turns no longer match the history before them. If you keep this design, either send `drop_block` from the swap onward, which drops the mismatched reasoning instead of failing the request, or strip the thinking from the kept turns yourself. The recommended shape, though, is simple compaction done synchronously.